**Updating older MCP tunnel automation**

Scripts written against the earlier tunnel endpoints on Claude Platform still run for now, since a migration window keeps them working. Bringing them up to date for MCP tunnels (research preview) means replacing three values:

- Path: `/v1/organizations/tunnels` changes to `/v1/tunnels`.
- Beta header: `mcp-tunnels-2026-05-19` changes to `mcp-tunnels-2026-06-22`.
- Workload Identity Federation token scope: `org:manage_tunnels` changes to `workspace:manage_tunnels`.

The old values identify the deprecated Admin API surface, and the new ones identify the Tunnels REST API.